**Did the second entry in my fallback list ever run?**

A request to `claude-opus-5-5` names two models in `fallbacks`, and the developer wants to know whether the API stopped at the first or went on to the second. The response can settle it. With server-side fallback, a Claude API beta that reruns a request on a different model after a safety classifier refuses it, every model that ran is reported in sequence. The field that carries this ordered record is `usage.iterations`.